An older service that Chen inherited caps Claude's output on Vertex AI at 1000 tokens through `max_tokens`. He now wants the model to reason before answering, so he gives it 1024 tokens for that step and leaves the cap alone. A teammate flags the change in code review, saying the two numbers cannot work together.

The teammate is right. Chen is enabling extended thinking, and the 1024 is its thinking budget (`budget_tokens`), the maximum number of tokens Claude can use for reasoning. When the feature is on, `max_tokens` must exceed the thinking budget. For a budget of 1024, `max_tokens` has to be at least 1025, so matching it at 1024 is not enough either. Lowering the budget is no way out, since 1024 is the minimum allowed. Chen must raise `max_tokens`, and in practice he should go well beyond 1025.